When one particular federation issuer has to be read or changed in the Claude API, its ID goes at the end of the path: `/v1/organizations/federation_issuers/{federation_issuer_id}`. Reading uses GET and changing uses POST, both authenticated by an OAuth access token that has the `org:admin` scope rather than by an Admin API key. In the beta organization reference, these operations are called Get Federation Issuer and Update Federation Issuer.